**Reconnect or give up: stream failures in a Managed Agents client**

An error that arrives as an event in the middle of a Claude Managed Agents stream reports status 200, so the Python reference loop for custom tools (beta; Python 3.11+, `anthropic` 2.19.0+) handles it as recoverable. It pauses for 1 second and reconnects, as it does for 408, 409, 429, 5xx and errors without a status code. Remaining 4xx statuses, such as 401 or 403, are raised to the caller. All of these cases are distinguished by the `status_code` of the SDK's `APIError`.

```python
status = getattr(error, "status_code", None) or 500
fatal = 400 <= status < 500 and status not in (408, 409, 429)
```